The identity provider at a translation agency accepts traffic only from a short list of source IP addresses, and Anthropic isn't on it. The engineer connecting the terminology MCP server through a Claude Enterprise MCP tunnel has already given this OAuth authorization server a route on the tunnel, but hasn't published split metadata. The plan was to send the Owner the usual add-connector instructions.

Those instructions don't fit here, because they leave **Tunnel OAuth configuration** off. With an authorization server that is inside the network or whose allowlist blocks Anthropic, a route on the tunnel, and no split metadata, the right path is the procedure for setting the **Tunnel OAuth configuration**, followed in place of the standard steps. The choice depends on both conditions: with no route, the separate OAuth sign-in setup applies, and with split metadata the standard steps can apply.